To erase the system prompt or the description of a Claude Managed Agents agent, a request sends an empty string or null, since simply leaving the field out keeps the old text. This body clears both:

```json
{"system": null, "description": ""}
```

New text has size limits: 400,000 bytes of UTF-8 for the prompt, and a length of 2048 for the description. The fields involved are `system` and `description` in the beta Update Agent endpoint, `POST /v1/agents/{agent_id}`.